**Where does the Research Desk's weekly memo end up?**

It is written to two files and also returned as the reply. The Research Desk is workshop sample code for Claude Managed Agents in Anthropic's anthropics/cwc-workshops repository, and its weekly memo prompt, `memo_task.md`, tells the agent to write the memo to both of these paths:

```
/mnt/session/outputs/weekly-memo.md
/memos/<today>-weekly.md
```

The first is the session output file. The second is in the desk memory, the shared memory store that the desk keeps, and its file name carries the current date. The last step of the prompt then says, "Your final reply is the memo itself."